A QA tester notices that the company's Zoom capture service reacts when a meeting begins but stays silent for webinars. He wants the full list of notifications that the handler ought to recognize, for both beginnings and endings.

The SDK Quickstart for `@zoom/rtms`, part of the RTMS skill in the partner-built Zoom plugin (anthropics/knowledge-work-plugins repository), gives six webhook event names that cover all RTMS products. Three mark a start: `meeting.rtms_started`, `webinar.rtms_started` and `session.rtms_started`. Three mark a stop: `meeting.rtms_stopped`, `webinar.rtms_stopped` and `session.rtms_stopped`. The names matter because they are the only part that differs between meetings, webinars and Video SDK sessions; the rest of the protocol is identical. He compares the handler against these constants:

```javascript
const RTMS_EVENTS = ["meeting.rtms_started", "webinar.rtms_started", "session.rtms_started"];
const RTMS_STOP_EVENTS = ["meeting.rtms_stopped", "webinar.rtms_stopped", "session.rtms_stopped"];
```